Late in a long refactoring session, in which Claude has been reading files and running commands, an open-source maintainer gets a 400 error from Claude Code. She checks her Wi-Fi and wonders whether Anthropic's servers are down. Claude Code classifies these three messages as request errors:

```
API Error: 400 due to tool use concurrency issues
API Error: 400 orphaned tool_result in conversation history
API Error: 400 duplicate tool_use ID in conversation history
```

That category is separate from network errors and from server errors such as `API Error: 500 Internal server error`. All three messages concern tool use: a `tool_use` is a tool call and a `tool_result` is its outcome. The second and third locate the problem in the conversation history. The messages apply in the Claude Code CLI, the Desktop app and cloud sessions alike.